"If a machine tells me there is a bug, what do I actually get?" asked a developer who handles security reports for an open-source parser. She had lost too many weekends to vague messages that gave her no way to confirm the problem.

With OSS Scanner, Anthropic's opt-in scanning service for eligible open-source projects, each report has defined contents. It brings a self-contained reproducer, meaning something that demonstrates the problem by itself, and an explanation of the vulnerability. A candidate patch, a proposed fix, is included when there is one, so some reports may arrive without it. She can run the reproducer, read the explanation, and then weigh any patch. That check matters because the reports come straight from the model without human review, and a report can be wrong.